`review-responses/`, the Case bucket prefix for your response files in Enterprise Frontier Safeguards (beta), isn't read the moment a file lands. Anthropic looks at it on a schedule, so allow a day. During that wait the Safety Case, Anthropic's request to investigate a set of messages, can keep showing `status.type` as `open` even though your file of findings is valid. The prefix is written here as it appears on Amazon S3; on Google Cloud Storage, response files go to `<organization ID>/review-responses/<case_id>.json`.